An IT administrator at an advisory firm set up several data connections last week, and they work. Today an advisor forwards him a screenshot reading "No installed connectors found" and asks whether everything has broken.

The alts-brief skill in Anthropic's Claude for Financial Advisors plugin describes this message as unreliable evidence. According to the skill, `ListConnectors` can give that answer even in a session with several live, working connectors, and in some clients it renders a user-facing card rather than returning data at all. The skill therefore says that `ListConnectors` explains a gap and never establishes one, and that an empty result means unknown, never "nothing is connected". It tells Claude to look for the tools before trusting the registry, using `ToolSearch` by the platform's name when they aren't in its own list. Whether a platform is connected is what the data read sent to it returns.